Zero or one: those are the possible tool-call counts when a Claude API request to Claude Opus 5.5 or Claude Fable 5.1 caps calls with this `tool_choice`:

```json
{"type": "auto", "disable_parallel_tool_use": true}
```

Ruling out zero would take a forcing type, `any` or `tool`, and these models, like the others that reject forced tool use, return a 400 for both. `disable_parallel_tool_use` supplies the ceiling but no floor. Code that needs the single call should check that it was made and retry otherwise.